**Getting cost per tag value across projects, chats and sessions**

To see what each value of a tag costs when claude.ai projects, chats and sessions are all counted, group a Usage and Cost Analytics API cost report by that tag. The dimension has a fixed part, `claude_apps`, that must not change, and a bracketed part that holds your organization's tag key. For a key named `cost_code`, the result is `tags.claude_apps[cost_code]`. Eligible Claude Enterprise organizations can use this chat and session tag reporting in beta.